**Having reconciliation results saved where they belong**

To have finished journal entries land in a chosen folder, the destination needs to be set up ahead of time. Granting folder access first is what allows Claude to save the reconciliation output there itself. In Claude Cowork, this means directing the session to the intended folder before the reconciliation begins.